**Create Session request body on Amazon Bedrock**

The body of Create Session (`POST /anthropic/v1/sessions`, Managed Agents beta on Amazon Bedrock) describes the session to build. In Anthropic's example, `agent` is an agent ID, `environment_id` is a sandbox ARN, `execution_identity` is the IAM role the session runs as, `initial_events` holds a first user message, and `title` is a readable label. The example's `resources` array is left out here:

```json
{
  "agent": "agent_011CZkYpogX7uDKUyvBTophP",
  "environment_id": "arn:aws:bedrock-agentcore:us-east-1:111122223333:runtime/example-sandbox-a1b2c3d4e5",
  "execution_identity": {
    "role_arn": "arn:aws:iam::111122223333:role/ExampleRole",
    "type": "aws_role"
  },
  "initial_events": [
    {"type": "user.message", "content": [{"type": "text", "text": "Summarize claim 2291."}]}
  ],
  "title": "Claim 2291"
}
```